It is possible to administer an organization in Claude for Government and still be unable to message Claude. The reason is that the right to manage and the right to use Claude are two separate grants. Messaging depends on a seat, which provides a usage allowance, while management depends on the role, and being an organization owner does not supply the seat.